An aquarium's developer let Claude read `/tides/` on a marine data site. Now Claude's requests through the proxy for other paths on that site fail, although the general network setting permits them and nothing forbids them.

This is Claude Tag's fallback rule (API in beta, Claude Enterprise organizations only), in an environment that Anthropic hosts. When no domain entry or Bundle credential matches a request, Agent Proxy looks at the host. If an allow entry limits that host to some methods or paths, the unmatched request is refused, whichever precedence level holds the entry. For any other host, the environment's network access setting decides.

Two kinds of allow entry don't cause this refusal: an entry for `*`, and one limited only by port. To restore the other paths, the developer can update the entry with `path_patterns` set to `null`, which matches every path.